Five sample dialogues for a museum's visitor chat have been pasted into a prompt as one run of text. The developer can barely tell where one conversation stops or who is speaking.

Anthropic's customer support guide for Claude shows a format to copy. Its Python string `EXAMPLES` begins with the sentence "Here are a few examples of how you can interact with customers:". Each exchange then gets numbered tags, from `<example 1>` ... `</example 1>` up to `<example 5>`. Inside the tags, `H:` labels the customer's turn and `A:` labels the assistant's. Adapted to the museum:

```python
EXAMPLES = """
Here are a few examples of how you can interact with customers:

<example 1>
H: Are you open on Mondays?

A: We're closed on Mondays. Can I help you pick another day?
</example 1>
"""
```

The tags mark each dialogue's boundaries and the labels identify the speakers. The remaining four dialogues continue with numbers 2 through 5.